**Runbook: enabling HIPAA readiness for a Claude API integration**

*Applies to:* organizations that handle protected health information (PHI) and call the Claude API at `api.anthropic.com`.

**Why this arrangement.** HIPAA readiness is the one to use for PHI, and zero data retention (ZDR) does not have to be added to it. The two work differently. HIPAA readiness does not demand immediate deletion. It applies a wider set of privacy and security safeguards than ZDR, namely encryption, access controls and audit logging, which protect PHI throughout its lifecycle.

**Procedure**

1. Read the full HIPAA Implementation Guide, which covers Claude Enterprise and configuration requirements. It is in the Anthropic Trust Center: https://trust.anthropic.com/resources.
2. Review and execute the Business Associate Agreement (BAA). Eligible organizations do this directly in the Claude Console.
3. Enable HIPAA readiness for the organization, also from the Claude Console. A signed BAA and a HIPAA-enabled organization are both required.
4. List every API feature that will touch PHI and find each in Anthropic's feature eligibility table. HIPAA readiness covers eligible features only. Legacy zero data retention (Legacy ZDR) is likewise limited to eligible features of the Claude Messages and Token Counting APIs, so read the entry for the arrangement you hold.
5. Process PHI through supported API features, which supports the organization's HIPAA compliance. Do not process it through the Claude Console interface: enabling the setting there is supported, but handling PHI there is not covered.

**Questions about ZDR.** If a stakeholder asks which products and features are ZDR-eligible today, point to the contract terms or the Anthropic account representative.